**The `stop_reason` check in background compaction**

Background compaction (async compaction), a Messages API beta enabled by `compact-2026-09-04`, summarizes earlier messages while the conversation continues. It uses the same `stop_reason` check as the regular compaction loop, which waits for its summary. A response without a compaction block leaves the history as it was. In this Python SDK function, `sent` is the number of messages the compaction request held:

```python
def swap_in(history, summary, sent):
    if summary.stop_reason == "compaction":
        history[:sent] = [{"role": "assistant", "content": summary.content}]
```

Any other `stop_reason` skips the replacement. Nothing is pending afterward, so the program can start a new compaction request.